`scripts/test-hook.sh` is a development utility in the hook-development skill of Anthropic's plugin-dev toolkit. It tests Claude Code hooks with sample input before deployment. A hook is an automation script that runs in response to a Claude Code event. In the skill's implementation workflow, this test comes after the hooks.json configuration has been validated and before testing inside Claude Code with `claude --debug`.